BlackRock Advisor Center is a connector listed in the Claude marketplace on claude.com. Its audience is financial advisors, and its listing summarizes the job as "Build, analyze, and compare portfolios for advisors." The connector works by bringing Advisor Center 360° insights and analytics into Claude, where an advisor can analyze client portfolios, understand risk, stress test market scenarios, and compare investment alternatives.